`science` is the value that the `product` field uses for Claude Science in `GET /v1/organizations/analytics/usage_report`, the legacy Claude API usage report that Claude Enterprise organizations read with a `read:analytics` API key. It does not necessarily hold all related usage. Use of the Claude Science plugin in chat and Cowork can be reported under `chat`, `cowork` or `chat_cowork_unified` (Chat and Cowork unified) instead.